"Beyond the basics with Claude Code" is a session from Code with Claude, listed among the London sessions (the ones marked "ldn"). Its subject, in the words of the session description, is "the mechanics that separate basic Claude Code use from real leverage." Anyone who wants to see the session can watch it, since a recording is available from the session's page on claude.com.